**Debugging Claude calls in C# with content in the traces**

A developer inspecting Claude API calls may want the OpenTelemetry traces to record content. With the Anthropic C# SDK, the request for that is made on the client as it is created, two objects deep: within `OpenTelemetry`, within `Traces`, set `ContentMode`. Besides `using Anthropic;`, the file needs an import of `Anthropic.Core`, home of the value to assign, `OpenTelemetryContentMode.Content`.

```csharp
using Anthropic;
using Anthropic.Core;   // OpenTelemetryContentMode

AnthropicClient client = new() { OpenTelemetry = new() { Traces = new() { ContentMode = OpenTelemetryContentMode.Content } } };
```